`Cleanup()` is the function that the Zoom plugin's Windows Meeting SDK Custom UI example (anthropics/knowledge-work-plugins) runs on meeting end. It destroys the video elements, the video container, the share render, the Custom UI manager and the Win32 window, in that order. Each of the four pointers is null-checked first and set to `nullptr` afterwards.

```cpp
void Cleanup() {
    if (pVideoContainer) {
        pVideoContainer->DestroyAllVideoElement();
        pCustomUIMgr->DestroyVideoContainer(pVideoContainer);
        pVideoContainer = nullptr;
    }
    if (pShareRender) {
        pCustomUIMgr->DestroyShareRender(pShareRender);
        pShareRender = nullptr;
    }
    if (pCustomUIMgr) {
        DestroyCustomizedUIMgr(pCustomUIMgr);
        pCustomUIMgr = nullptr;
    }
    if (hMyWindow) {
        DestroyWindow(hMyWindow);
        hMyWindow = nullptr;
    }
}
```